**Why the top setting did not stick**

Hiroshi spent Monday untangling a concurrency bug with Claude Code turned up as far as it goes. On Tuesday he opened a new session and found the setting had dropped back. Other levels he had picked with `/effort` always carried over, so he suspects a bug.

The behavior is deliberate. The effort level tells the model how many resources to spend, and max uses enough of them that Claude Code makes it session-only, so nobody leaves it on by accident.

For another day on the hard bug, Hiroshi can simply ask for it again at launch:

```
claude --effort max
```

The one way to keep max beyond a single session is the environment variable:

```
export CLAUDE_CODE_EFFORT_LEVEL=max
```

Set that way, max is no longer limited to the session, so he should remove it when the work is done.